**Exiting or resetting the MCP tutorial chatbot**

A person chatting with Claude through the TypeScript MCP (Model Context Protocol) tutorial client, docs version 2026-07-28, types `clear` to start over and `quit` to leave. Starting over discards the stored history and prints `Conversation cleared.`:

```typescript
this.messages = [];
```

Pressing Enter on a blank line sends nothing and brings back the `Query:` prompt. Both commands are compared in lowercase after the input is trimmed, so capital letters also work. The `readline`-based method that handles this input is `chatLoop`.